Adjusting adaptive thinking, the Claude Platform feature that lets Claude choose whether and how long to reason on a request, makes sense in four situations:

1. Long reasoning shows up on requests that do not need it.
2. A request that needed care receives a fast, shallow answer.
3. Only some turns of a conversation are hard.
4. The model being called answers without thinking unless it is asked to think.